A platform engineer upgrades the MCP (Model Context Protocol) client inside her company's support tooling, and a login connection that worked for months now reports a problem with the server's declared identity. Nobody touched the server.

SEP-2468, the Final MCP proposal created 2026-03-25 about the `iss` issuer parameter, warns of this outcome. It comes with a requirement to validate authorization server metadata under RFC 8414 Section 3.3. That requirement is nothing new: it repeats a MUST already in the RFC. A client that had not been enforcing it may, on upgrade, expose issuer misconfigurations that were there all along.

She should therefore look at the server's issuer configuration as a possible cause. The check matters because the issuer a client records comes from that validated metadata, and a received `iss` is compared against it. The current MCP specification, not the SEP, holds the authoritative requirements.